**If I write instructions for one Slack channel, do they override the ones we set for the whole workspace in Claude Tag?**

No, they are added on. Claude Tag (Claude in Slack) has three scopes that can each hold custom instructions: the **Slack** scope, which covers every connected workspace and channel; a workspace scope, which covers the channels in one workspace; and a channel scope, which covers one channel. Claude concatenates the text in a fixed order: **Slack** first, then the workspace, then the channel. A channel's instructions therefore extend what is set above them and never replace it. If the workspace text says where to file tickets and the channel text describes a team convention, Claude reads both in that channel, with the workspace text ahead of the channel text.